**Q: Does stock that I've ordered but haven't received count toward how long my inventory will last? I believe it does in the inventory-planner skill.**

It does. The inventory-planner skill in Anthropic's small-business plugin calculates days of cover, the number of days that stock will last, with inbound units included:

```
days_of_cover = (stock_on_hand + units_on_order) ÷ stockout_velocity
```

Here `stockout_velocity` is the higher of the item's 7-day and 28-day daily sales rates. The skill explains the choice with an example: an item with 4 days on the shelf and a pallet landing Thursday is not about to stock out. Flagging that item as urgent would teach the owner to ignore the urgent list.